**Q: We call `cleanup()` when a user signs out and when our React Native app shuts down. Does that line up with what's recommended for the Zoom Meeting SDK?**

It does. The Zoom plugin for Claude, a partner-built plugin in the anthropics/knowledge-work-plugins GitHub repository, ends its recommended React Native lifecycle with a call to `cleanup()` on app shutdown or logout, the two moments you describe. It is the sixth and last step. The five before it are wrapping the tree with `ZoomSDKProvider`, running `initSDK` once, checking `isInitialized()`, calling `joinMeeting` or `startMeeting`, and letting the native Meeting SDK UI and session run.